SDK support for `code_execution_20260120` was added on June 18, 2026 in Python, TypeScript, Go, Java, Ruby, PHP, and C#. This version of the Claude API code execution tool added REPL state persistence and was the minimum version for programmatic tool calling. Adopting it meant setting the tool's `type`, with no beta header:

```
type: "code_execution_20260120"
```

It was available on Claude Fable 5, Claude Mythos 5, Claude Opus 4.5 and newer, and Claude Sonnet 4.5 and newer.